Item B9 of the binder-gauntlet skill, in Anthropic's anthropics/life-sciences repository, handles immunogenicity of designed protein binders. If an HLA-II epitope predictor is available, it reports predicted epitope density against reference proteins; otherwise immunogenicity is listed under "not checked". The skill notes that "humanness" is undefined for de novo sequences, that aggregation and epitope content are the computable levers, and that the real assessment is done in vitro.